A warehouse-inventory tool needs a quick test session started by hand, and its developer is tired of quoting every key in a small JSON object inside a shell command.

In the `ant` CLI for the Claude API, most of that quoting is optional. A scalar field, meaning a single value such as a title, maps straight to a flag. A structured field takes strict JSON or a relaxed syntax that resembles YAML, where keys go unquoted and quotes around strings may be left off. Creating a session, which is a beta resource, shows both kinds:

```bash
ant beta:sessions create \
  --agent '{type: agent, id: agent_011CYm1BLqPXpQRk5khsSXrs, version: 1}' \
  --environment-id env_01595EKxaaTTGwwY3kyXdtbs \
  --title "CLI docs test session"
```

`--agent` carries an object in the relaxed form, while `--environment-id` and `--title` carry plain scalars. JSON that she already has can go into `--agent` as well.